A C# developer looking for Anthropic's SDK will find the core library, the platform providers and the MCP helpers side by side in a single workspace. The core package is named Anthropic. Bedrock, Foundry, Vertex AI, AWS and Google Cloud each have a provider package: Anthropic.Bedrock, Anthropic.Foundry, Anthropic.Vertex, Anthropic.Aws and Anthropic.GoogleCloud, in that order. Helpers for MCP ship as Anthropic.Mcp. The repository that gathers all seven packages is anthropics/anthropic-sdk-csharp.